**Q: Resumption beta header is on my batch. Is that all the setup?**

Claude Message Batches API. I added a header and figured every request inside could now be resumed.

**A:** The header is half of it. Resumable Messages, the beta feature that lets a paused turn be continued with a token, needs two settings in a batch. First, send the `resumption-2026-10-08` beta header each time you create a batch, including later batches that resume turns. If you use an SDK, call its beta batch methods. Second, opt in request by request: the `params` of every request you may want to resume needs this field.

```json
"resumption": {"type": "enabled"}
```

Add it alongside fields such as `model` (for example `claude-opus-5-6`), `max_tokens` and `messages`.